**User usage and user cost reports for an organization in Python**

For the user cost report of an organization, the request is GET /v1/organizations/analytics/user_cost_report and the items are `BetaAnalyticsCostUsersItem`. For the user usage report, it is GET /v1/organizations/analytics/user_usage_report with `BetaAnalyticsUsageUsersItem` items. Results of both reports are held in a `SyncReportPageCursor`. The Anthropic Python SDK names these beta methods `client.beta.organization.analytics.user_cost_report.list(**params)` and `client.beta.organization.analytics.user_usage_report.list(**params)`.

```python
client.beta.organization.analytics.user_cost_report.list(**params)
# SyncReportPageCursor[BetaAnalyticsCostUsersItem]
client.beta.organization.analytics.user_usage_report.list(**params)
# SyncReportPageCursor[BetaAnalyticsUsageUsersItem]
```